Having lost a weekend to a certificate swap at a previous job, a developer at a laundromat-payments startup drafts a plan to re-download all saved log statements whenever Anthropic changes the key that signs them.

The plan can be dropped. The statements are checkpoints of Claude Platform's transparency log, a beta part of Access Transparency (available to eligible customers), and a planned key rotation leaves them valid. The verifier keys endpoint returns the public keys that sign checkpoints. In a planned rotation, the new key joins that list before it starts signing, and earlier keys stay listed. Checkpoints the startup already holds therefore keep verifying.

The developer makes the verifier work from the list of keys instead of a single key, so that an old checkpoint checks against an earlier key and a new one against the added key. The saved checkpoints stay untouched.